**How do I tell the MCP tunnel which of my servers to forward to? They're in-cluster Services on a managed Kubernetes offering, if that matters.**

List them under `gateway.config.routes` in the values for Anthropic's MCP tunnel Helm chart 2.1.0 (research preview on Claude Platform). Each entry maps a route name to the URL of an upstream MCP server:

```yaml
gateway:
  config:
    routes:
      docs: http://docs-mcp.internal:8080
      search: http://search-mcp.internal:8080
```

Claude then reaches these at `docs.<your-tunnel-domain>` and `search.<your-tunnel-domain>`.

The managed cluster can matter. Some managed Kubernetes distributions allocate the Service CIDR outside the standard private ranges. On those, routes that target in-cluster Services also need `gateway.config.upstream.allowed_ips`, the proxy setting tied to upstream IP validation. This holds for both programmatic and manual installs.